# Design review: a slide deck skill for Claude Cowork

**Proposal.** A teammate drafted a Claude Cowork skill, a folder that teaches Claude a specific kind of work, for producing the team's branded slide decks. The draft consists of a SKILL.md file. The author asked two questions: where the brand materials go, and whether the skill is incomplete until it has all four kinds of files.

**Background.** The four kinds divide the work among themselves. Instructions, kept in SKILL.md, tell Claude what to do. Assets hand it the raw materials. References show it what good looks like. Scripts let it run repeatable parts the same way every time.

**Comment 1: add the brand materials as assets.** The logo, the fonts, the brand template and the slide master are exactly what assets are for. They are the raw materials that a skill draws on to produce real-looking output, and a branded deck depends on them. Put them in a brand asset folder that accompanies SKILL.md.

**Comment 2: four types are not a requirement.** Any combination is valid. Some skills are nothing but SKILL.md, and for some processes that is perfectly fine. Some add a brand asset folder, as this one should. Others carry instructions, assets, references and scripts together.

**Comment 3: let the work decide the rest.** Add references if the team has past decks that set the bar to match. Add a script if some part of the process, such as chart formatting, should happen the same way every time. Anything the work does not need stays out.

**Outcome.** The skill goes ahead as SKILL.md plus a brand asset folder.